**Q: My notes app does quick tagging and also long research summaries. Can one Swift app use Apple's local model for the first job and Claude for the second?**

Yes, and the choice is made in your code. With Claude for Foundation Models (a beta Swift package for the OS 27 betas), each `LanguageModelSession` uses whichever model your app passes to it. Build the tagging session with Apple's on-device model, which is fast, available offline, and sized for lightweight tasks. Build the summary session with a Claude model:

```swift
let claude = ClaudeLanguageModel(name: .opus5_5, auth: auth)
let summarySession = LanguageModelSession(model: claude)
```

In this snippet `auth` is your configured credential. Both models share the same session API, so moving a feature from one to the other means swapping the `model:` argument.